**Q: New to this. In the Sentry triage example for Claude Managed Agents, which script sets up the schedule, which one runs it right now, and how do I see whether earlier runs broke?**

Three scripts in `managed-agents/sentry` of anthropics/claude-quickstarts cover those jobs.

`deploy.py` sets up the schedule. It calls `deployments.create` with a cron schedule, or calls `update` to re-pin a deployment that already exists. A deployment is the scheduled job that starts the agent's sessions.

`run_now.py` is the manual trigger. It starts a run, streams the session, and downloads the report, `TRIAGE_REPORT.md`.

`runs.py` is where to look for past trouble, since it shows run history and failures.

```bash
uv run python deploy.py
uv run python run_now.py
```